**Reviewing a tool loop for parallel tool use**

*Q:* I'm code-reviewing our Claude API agent loop. My understanding is that parallel tool use is handled for us once Claude emits multiple calls in one response. Anything to check on our side?

*A:* The speedup depends on your application. Parallel tool use means Claude calls several independent tools in one response, and the latency disappears only if your code does its part. Check three things:

- The calls execute concurrently, not one by one in a loop.
- Every tool result goes back in a single user message, placed before any text.
- Nothing in the code disables parallel calls.

Flag the exceptions too. Tools with side effects, or tools whose order matters, may need to stay sequential.